**I'm starting a single-cell project and will also want GEO data and Reactome pathways. What in Claude Science covers these?**

Three plugins from the **Claude Science: Life sciences** set in Claude apply.

The Single cell plugin combines and annotates cells using scvi-tools, and it also covers CZ CELLxGENE CellGuide and GTEx Portal. GEO comes under the Omics datasets plugin, whose other resources are ArrayExpress, MetaboLights, MGnify, and PRIDE. Reactome is in the Pathways plugin, next to Complex Portal, IntAct, and STRING.

In your workflow, that means Omics datasets for GEO, Single cell for combining and annotating the cells, and Pathways for Reactome.